An administrator named Hugo maintains his company's lists of permitted and blocked plugin catalogs for Claude Code. Some plugins load automatically from `.claude/skills/` folders, and since they come from no catalog, he has no repository address to put on a list.

Claude Code gives these plugins the name `skills-dir`, and the same word serves as a source value in two policy lists, `strictKnownMarketplaces` and `blockedMarketplaces`. Hugo refers to the auto-loaded plugins in either list with this object:

```json
{"source": "skills-dir"}
```

This value is valid only in policy lists, so Hugo writes it in those two settings and nowhere else. Because Claude Code uses `skills-dir` for plugins that don't come from a marketplace, the name is also reserved: nobody can give a plugin marketplace the name `skills-dir`.